**`limit` on user preferences is a ceiling, not a promise**

`limit` sets the page size on the Claude Compliance API user preferences endpoint, which is in beta and serves only Claude Enterprise organizations. The default is 20 and the maximum is 100. A page may contain fewer records than `limit`, even zero, while more pages remain. Fetch the following page by sending the returned `next_page` token unchanged as `page`. The list is finished only once `next_page` is `null`, which coincides with `has_more` being `false`.